**Q: I keep some skills in `frontend/.claude/skills` and start my Code sessions at the repo root. They used to load during the session, and now they don't. Is that a bug?**

It is an intended change if Claude Code's sandbox is on. In Claude Desktop v4.23118.1 (2026-11-09), Code sessions were changed so that skills in a subfolder's `.claude/skills` folder no longer load during a session when the sandbox is on. To use those skills, start the session in the subfolder that holds them. In your case, that means starting the session in `frontend` instead of at the repository root.